A nightly job at an online bookstore replaces the secret that Anthropic uses to deliver traces to the store's monitoring tool, then revokes the old secret. One morning the dashboards for the recommendation assistant are empty. The job had been authenticating to Anthropic with an API key.

The secret lives in the headers of an OpenTelemetry destination, the setting that tells the Claude API where to send spans and how to authenticate. When the Claude API refuses the job's key, the update does not happen and the destination keeps the old credentials. Deliveries then fail once the observability platform revokes those credentials.

On the Claude API, a rotation job should send an `org:admin` token for a service account with the admin role, not an API key. Changes to destinations always refuse a Console Admin API key, and by default they refuse other API keys as well.